`usage.fallback_credit` is the response field for checking that the fallback credit applied to a retry made by client-side fallback. That feature, in beta on Claude Platform, is an SDK middleware that retries a refused request on the fallback models a developer lists. Read the field on a non-streaming response, such as one from a `client.beta.messages.create` call made without streaming.